**Worked example: budgeting a year of log analysis on Claude Mythos 5**

An organization verified through Anthropic's Cyber Verification Program plans to send 20 million input tokens to Claude Mythos 5 (`claude-mythos-5`) each month and expects 2 million output tokens back. Its finance lead asks what the work will cost and how long the model will be offered.

*Step 1: base cost.* Prices are quoted per million tokens (MTok). Claude Mythos 5 charges $10 / MTok for input and $50 / MTok for output, so the month comes to 20 × $10 + 2 × $50 = $300.

*Step 2: batch cost.* Batch API requests receive a 50% discount on input and output. Sending the same volume as batches brings the month to $150.

*Step 3: caching.* If the prompts are cached, three more Claude Mythos 5 rates matter: $12.50 / MTok for a 5m cache write, $20 / MTok for a 1h cache write, and $1 / MTok for a cache read. The cache read price differs from model to model, so the $1 figure should not be copied into an estimate for another model.

*Step 4: cite the prices.* Claude Platform publishes its full price list at https://platform.claude.com/docs/en/about-claude/pricing. That Pricing page covers batch discounts and prompt caching rates as well, so one link supports steps 1 through 3.

*Step 5: check the horizon.* Claude Mythos 5 was released on June 9, 2026, and retires not sooner than June 9, 2027. Commitments of this kind are given for every Claude model on the "Model deprecations" page of the Claude Platform documentation, next to each model's lifecycle status. The engineer attaches that page to the budget as the answer to the finance lead's second question.